A developer maintaining an essay-feedback tool for writing coaches stores the model name in a settings file. He is adding a second deployment on Amazon Bedrock and is unsure of two things: which string to enter there, and how Claude model names relate to versions.

The string is the model ID, and it can differ by platform. Claude Opus 5.6 is `claude-opus-5-6` on the Claude API, Microsoft Foundry, Claude Platform on AWS, and Claude Models on Google Cloud (both Google managed and Anthropic managed). On Amazon Bedrock (bedrock-runtime) it is `global.anthropic.claude-opus-5-6`, so his settings file needs a separate value for that deployment.

His versioning question involves three concepts: model IDs, aliases, and pinned snapshots. Anthropic explains how they work under "Model IDs and versioning":

https://platform.claude.com/docs/en/about-claude/models/model-ids-and-versions